**The continuation user turn for current Claude models**

A continuation user turn is a new user message that asks Claude to resume a response cut off at `max_tokens`, the request's output limit. It is the method to use with Claude Opus 5.5, Claude Sonnet 5.5, Claude Fable 5.1 and Claude Haiku 5.5, in place of an assistant prefill (a request ending with an assistant message), which those models reject with a 400. A suitable wording is "Continue exactly where you left off." In the Anthropic Python SDK the new turn is written as:

```python
{"role": "user", "content": "Continue exactly where you left off."}
```